Noor has trimmed the permissions of the cloud identity for Claude Code's self-hosted Agent Proxy and wants an extra layer that stops risky cloud calls from sessions, in case her policy missed something.

The proxy offers blocks for this, and they're off by default. Before adding a cloud identity entry to the proxy's secrets file, she sets an environment variable:

```
SELF_HOSTED_AGENT_PROXY_BLOCK_DANGEROUS_CLOUD_CALLS=all
```

If sessions need calls that `all` blocks, she can set it to a list of block types instead; `storage`, for example, refuses S3 copies and batch deletes. These blocks are best effort, so Noor shouldn't treat them as the boundary. The identity's own permissions remain the limit to rely on, whether the proxy uses an AWS or a Google Cloud identity.